A bioinformatics developer is often asked by bench scientists to pull two studies out of Benchling and report what differs between them. He has been doing each pull himself and wants to know what happens if the scientists ask Claude instead.

With the Benchling connector in place, Claude handles both halves of the job. Asked to compare studies stored in Benchling, Claude connects to Benchling's agents to retrieve the study data. It then synthesizes a comprehensive summary with the key differences highlighted. For two example studies, ST042 and ST043, the summary called out different animal models, dose ranges, tissue collection scope, and strategic purpose.

A scientist connects Benchling from Customize → Connectors in Claude, signs in with a Benchling account, and tells Claude which studies to compare and what to understand about them.